**Q: `osascript` under srt on my Mac dies with error -600, and `open` fails too. What's blocking them?**

Anthropic Sandbox Runtime (`srt`) has `allowAppleEvents` off by default. Without it, `open`, `osascript` and anything that opens URLs or scripts other apps via AppleScript fails with AppleScript error `-600` ("Application isn't running") or LaunchServices errors (`-10822`, `-54`). Setting the boolean to true allows sending Apple Events and Launch Services open requests from the macOS sandbox.

The project's README warns that the sandbox then no longer provides code-execution isolation. A sandboxed command can launch other applications via `open` with no user prompt, and what it launches runs outside the sandbox's filesystem and network restrictions. Scripting apps that are already running is additionally gated by the user's per-app TCC automation consent.